Hardening hosts and looking after a credential are costs that appear only when you run an agent's tools yourself. In Claude Managed Agents (beta), an Anthropic-run cloud environment asks you to operate nothing. A self-hosted sandbox puts the worker hosts and their hardening on you, and the worker program needs a way to authenticate. That credential, also yours to operate, is the environment key. Workers on Claude Platform on AWS or Claude Models on Google Cloud (Anthropic managed) authenticate with platform credentials in its place.